The window for identifying files that Claude gave a user closes when the claude.ai chat is deleted. From then on, the Compliance API has no endpoint that lists leftover files by chat. A Claude Enterprise caller therefore records each `claude_file_` ID in advance, reading `generated_files` and the `files` field on assistant messages, and accepts that the collected set might miss some files that remain. Both fields come from Get chat messages, which stops returning the IDs once the chat is gone.